**Why the Claude usage limit notification can linger**

The notification that you're approaching a usage limit on a Claude Pro, Max, or Ultra plan may still be on screen at the moment your usage switches to usage credits. That timing can make it look as though access has ended. Usage credits let paid subscribers continue at standard API rates after an included limit is fully used. Two conditions apply: usage credits must be enabled, and funds must be available. When both hold, the next request goes through on usage credits.